**Is fallback credit an Opus-only thing?**

*A colleague said so, but we mostly run Sonnet and Fable on Microsoft Foundry.*

Your colleague is mistaken. Fallback credit, the Messages API beta that discounts a retry on another model after a refusal, lists ten models across four families:

- Claude Fable 5.2, Claude Fable 5.1, Claude Fable 5
- Claude Mythos 5.2, Claude Mythos 5.1
- Claude Opus 5.6, Claude Opus 5.5, Claude Opus 5
- Claude Sonnet 5.6, Claude Sonnet 5.5

All ten are in beta on the Claude API, Claude Models on Google Cloud (Anthropic managed and Google managed), and Microsoft Foundry hosted on Anthropic. Check your Foundry hosting, though: Foundry hosted on Azure lists only Claude Opus 5.5, Claude Opus 5, Claude Sonnet 5.6, and Claude Sonnet 5.5.